**What exactly do I lose by setting `setup.enabled: false` on the MCP tunnel chart?**

You lose the automation. That value switches Anthropic's Helm chart for MCP tunnels on Claude Platform (research preview) to manual provisioning, meaning no programmatic access. It is the path for teams that would rather not set up Workload Identity Federation.

```yaml
setup:
  enabled: false
```

Three things follow: the chart makes no API calls, the setup component does not run, and no cert-renew CronJob is deployed. The work moves to you: get the tunnel token from the Claude Console, generate a CA and server certificate, register the CA in the Console, load the credentials as Secrets, and sign a fresh server certificate at renewal time. Programmatic access remains the recommended option.